A call center supervisor notices that her staff paste the same canned replies into every chat and look worn down by midweek. She wonders whether other companies have described the same pattern.

Lyft did, in Anthropic's case study about its use of Claude. Before adopting Claude, Lyft's support felt robotic: customers moved through rigid workflows and received copy-pasted responses that did not address their actual situations. Lyft was also beginning to see signs of burnout among its agents. The cause was volume. Agents were trying to respond and close chats quickly, so they had no time to understand the issue and could not put a face and name to the interaction. The connection Lyft wanted to build with customers was lost, and the company needed a way to grow the business while improving customer experience.